For months, staff at an architecture practice have tuned Claude's Slack behavior by hand. An engineer now writes Terraform for the same workspace and channels, and the plan warns that settings will be cleared without showing what would be lost.

With the Anthropic Terraform provider's Claude Tag resources (beta, Claude Enterprise organizations only), the first apply of `anthropic_beta_claude_tag_slack_workspace` always clears omitted settings among `enabled`, `instructions`, `model`, `environment_id`, and `guest_policy`. The first apply of `anthropic_beta_claude_tag_slack_channel` does so if the channel is already set up.

The plan doesn't list stored values, and cleared ones can't be recovered. The engineer should import each channel and workspace first, which lets him see the stored values and keep them by declaring them in `settings`.